**From camera to screen in a native Win32 Zoom Video SDK app**

Sending the camera, seeing yourself and seeing others are three separate calls in a Win32 app on the Zoom Video SDK, all made on the start-video click, with the SDK drawing into the given HWNDs:

```
startVideo()
startVideoCanvasPreview(selfHwnd)
subscribeWithView(remoteHwnd)
```

Before that click, the app must already have joined the session. Joining comes after a custom delegate is created and registered, which in turn follows initializing the SDK with params. The partner-built Zoom plugin's guide puts one call ahead of everything else: `CreateZoomVideoSDKObj()`.